RAINN, the Rape, Abuse & Incest National Network, has a policy team that works on legislation like the Take It Down Act. According to CTO William Bondurant, this work means RAINN understands tech-enabled sexual abuse, abbreviated TESA, from the legislative side as well as from the support side. He said that this perspective shapes how RAINN builds its survivor-facing tools.